Docker mounts an empty directory if a host folder's name is changed from `cma-onprem` to `cma-server` in a mount definition during a Docker Compose upgrade of self-hosted Claude Managed Agents from 0.15.0 or earlier. Only paths inside the container, under `/etc` and `/run`, take the new name. To tell the halves apart, find the first colon in the `volumes:` line: the host path precedes it and keeps its name, and the container path follows it.